`Enter` and `Ctrl+C` undo approvals on the **Recently blocked** tab of `/permissions` in Claude Code's terminal interface, where you approve actions that the auto mode classifier blocked. Pressing `Enter` on an approved row takes back that approval, whether you gave it with `Enter` or with `r`, provided you haven't pressed `Esc` yet. Pressing `Ctrl+C` twice closes the dialog and discards all of your approvals.